The Anthropic SDK for Ruby, published as the `anthropic` gem, is licensed under the Apache License, Version 2.0. The project previously used the MIT License, and two things remain under it: versions of the SDK released before the license change, and third-party contributions that were merged before the change.